# Briefing for estimators: reading the quote-build cost sheet

Anthropic's Claude for Manufacturing plugin is a reference implementation, not actively maintained and provided AS IS. Its `quote-build` skill gives the estimator an internal cost-basis sheet alongside each customer quote.

**What the sheet contains.** It carries the cost buildup with every source, the comparables, the margin line and the figures block. Hours are listed per operation with rung, path, cutting data basis, setup and run, range, variance and drivers. A rung is a level on the skill's ladder of hour sources, which runs from current routing down to first principles.

**How lines are sourced.** The buildup covers material plus scrap allowance, labor, machine and burden, setup, outside processing and tooling. Every line points to standard cost, an actual purchase price with its purchase order and date, or a specific prior work order's actual cost. Labor, machine and setup follow the ladder rung by rung, with no blanket hours rule for the job.

**How rates are labelled.** Each value appears against its source:

- `MFG_LABOR_RATE` marks a value from the environment variable.
- *plant profile, confirmed by <name> on <date>* marks a rate that the rates file records as given by a named person and approved at onboarding. It has the same standing as an `MFG_*` value, needs no warning label, and appears on neither the assumptions list nor the gaps list.
- *plant profile, placeholder* marks a rate the plant recorded at onboarding, with its assumption, in the `## Plant context` block. It does price the job, but the affected lines and the whole sheet read "placeholder rate — not confirmed". It is named on the assumptions list, and the gaps list names it without its value.

Rates the model would supply itself, from benchmarks or lookups, are refused. Assumptions revealing pricing policy never enter the customer quote.